A small design agency on a standard Claude plan wants to keep Claude's Slack setup in version control, and its engineer is hunting for where to paste a beta header in the Terraform files. Two facts settle the matter.

The Anthropic Terraform provider manages Claude Tag, which is Claude working in Slack channels, through the Claude Tag API. That API is in beta and available only to Claude Enterprise organizations, so the agency needs a Claude Enterprise organization before this route is open.

The header needs no configuration. The provider sends `experimental-claude-tag-2026-10-21` on its own. Going through Terraform doesn't change the API's rules, though: the Claude Tag API's setting values, rate limits, and error codes apply to the provider's requests too.